On his first day, a contractor at a seed supplier clones the company's MCP server and finds no agreed way to run it while editing, compile it, launch it or wipe old output. Each developer has been typing different commands.

The project uses v1 of `@modelcontextprotocol/sdk`, which is the case covered by the Node/TypeScript MCP guide in Anthropic's mcp-builder skill (anthropics/skills repository). Its package.json template defines four scripts:

```json
"scripts": {
  "start": "node dist/index.js",
  "dev": "tsx watch src/index.ts",
  "build": "tsc",
  "clean": "rm -rf dist"
}
```

`dev` runs the TypeScript entry point `src/index.ts` in watch mode through tsx. `build` runs the compiler, `tsc`. `start` launches the compiled `dist/index.js` with Node, and `clean` removes the `dist` folder. He adds all four so the team shares one set of commands. For a new server, the guide points to the v2 guide.